Before sending a picture to Claude on Amazon Bedrock (bedrock-runtime), a developer encodes it as base64, confirms that the encoded result fits within 5 MB, and keeps the full request under the platform's lower total size. URL and Files API `file_id` sources are not an option. With those rules met, any Claude model there performs vision through the Messages API.